Free, Pro, Max and Ultra users were the four groups that Anthropic named on June 25, 2025 as having access to a new area of the Claude app for browsing, customizing and building creations made with Claude. Those users reach it through the sidebar in the app. The area is the artifacts space, announced that same day.